**Q: Can I open localhost for just one command in srt on Windows, or flip it at runtime?**

Neither works. In Anthropic Sandbox Runtime (srt) on Windows (alpha), the loopback mode, which `network.allowLocalBinding` names, belongs to the machine's install. It cannot change for a single command or through `updateConfig()`. Both attempts are refused the same way as a session that asks for a mode other than the installed one, with the code `wfp_loopback_mismatch`. The mode changes only by running `windows-install` again, elevated, with `--force`. Calling `reset()` and then `initialize()` makes the library re-check the mode.